**Comparison: what null does to Claude Tag settings in the Anthropic Terraform provider**

In the schema of the `anthropic_beta_claude_tag_slack_workspace` resource, null clears most settings, and `reply_mode` is the exception.

| Setting | What it holds | Effect of null |
|---|---|---|
| `enabled` | A Boolean for whether Claude is on | Clears it |
| `environment_id` | The environment Claude's sessions run in | Clears it |
| `model` | The model Claude uses | Clears it |
| `reply_mode` | How Claude takes part in a channel | Never clears it |

Each of the first three settings has a condition of its own. For `enabled`, a channel's `true` turns Claude on in that channel even when the workspace stores `false`. For `environment_id`, the value must identify an active environment of the organization (prefix `env_`) or one of the organization's self-hosted runner pools that every member may use (prefix `ccpool_`). For `model`, a model identifier or the name of a model line is accepted, provided the organization is entitled to it for Claude Tag.

`reply_mode` has four options: `automatic`, `mention_only`, `always_awake` and `thread`. It belongs to channels alone, so the result of an update depends on the target and on what is sent:

- A workspace update that sends a value is refused.
- A workspace update that sends null changes nothing.
- Null sent to a channel with no stored mode changes nothing.
- Null sent to a channel with a stored mode is refused.

The last refusal exists because a stored reply mode can be changed but never cleared. A caller that wants Claude's default behavior sends `automatic` in place of null.